**Claude for Intune and the app-protection policy requirement**

Claude for Intune, the managed version of Claude for iOS for Enterprise plan organizations, requires an Intune app-protection policy. The policy must include Claude for Intune and be assigned to everyone who will use the app. Timing matters: admins create it before anyone signs in, because the app signs out right away any employee to whom no policy applies.